**An apparent drop in Chat and Cowork numbers**

If spend, token, or message figures for Chat and Cowork seem to be shrinking in a Claude Team organization's reports, members moving to the new unified Claude experience can explain it. That experience brings chat and Cowork together, and usage by members who have access to it is filed on a third line. A correct total for these measures adds three lines: Chat, Cowork, and Chat and Cowork unified.